**Is there a way for my MCP server to nudge clients about what matters, like "show this one to the person" or "this one is recent"?**

Annotations do that. The Model Context Protocol (MCP) specification version 2026-07-28 defines three optional ones, `audience`, `priority` and `lastModified`, and they are supported on resources, resource templates and content blocks. They are hints to the client about how to use or display the resource. A client can use them to filter resources by their intended audience, to prioritize which resources to include in context, and to display modification times or sort by recency. For your two cases, `audience` covers who the resource is meant for and `lastModified` covers how recent it is.